**Troubleshooting: the limit warning is still showing, or Claude stopped despite usage credits**

Applies to Claude Pro, Max, and Ultra subscribers. Usage credits are the purchased balance that takes over, at pay-as-you-go pricing, when a plan's included usage is exhausted.

*Symptom: the notification about approaching your usage limit remains on screen and it looks as though you are cut off.*

This can happen briefly at the moment of the switch. With usage credits enabled and funds available, you have not been blocked. Send your next request; once it goes through on credits, the notification changes to "Now using credits."

*Symptom: requests stopped after running on credits for a while.*

Credits take over when any included limit is fully used: a five-hour session limit, the weekly limit, or the Fable weekly limit on Max and Ultra. They keep requests working until one of two conditions is met, so check both.

- You reached your monthly spend limit. Compare it with your month-to-date usage credit costs.
- Your balance ran out while auto-reload, the automatic purchase of more credits, was off.

*Symptom: Claude never switched to credits at all.*

Look at the toggle in Settings > Usage. Usage credits can be disabled there at any time, and while they are disabled you have only the usage included in your plan.

*Symptom: you can't tell what was included and what was billed.*

The usage dashboard in Settings > Usage reports consumption in real time and clearly separates included plan usage from usage credit consumption. Usage history lets you review earlier consumption patterns.